**Q: I assumed that once I attach the avatar and product photos in QuickDesign, the model figures out which is which and I can write the prompt normally. True?**

Not according to the QuickDesign skill. It says that just attaching multiple images doesn't tell the model how to use them, and it lists forgetting the `@ImageN` labels as a common mistake with nano-banana-2 and Seedance 2.0 R2V. Each `--reference-image` gets a label by submission order: `@Image1` for the first, `@Image2` for the second and so on. The prompt has to use those labels explicitly. The skill's example is:

```
@Image1 holds @Image2 / @Image3 in her right hand.
```

That line makes the first photo the person and the other two the item she is holding.